A journalist writing about which professions have taken up AI wonders whether teachers belong in the story at all.

Adeel Khan, founder of MagicSchool, argues that they do. MagicSchool is an AI copilot for educators and students that uses Claude. In Anthropic's case study, Khan says, "We're the fastest growing technology platform for schools ever." He also notes that, outside of coding assistant tools, MagicSchool may be "the most used domain-specific AI tool in the world."

On professions, he says, "when you think about professions that have embraced AI, it probably goes: programmers, engineers, and then educators – which is remarkable and largely unreported."

All three statements are Khan's own claims, so the journalist attributes them to him. She also keeps his hedges: MagicSchool "may be" the most used such tool, coding assistants are excluded, and the ranking is how it "probably goes."